`os.getcwd()` supplies the directory for bash commands in a normal run of Anthropic's orchestration mode example (Claude API, Python SDK, `claude-opus-5-6`), so the example works on a project when it is started from that project's directory. The commands are unsandboxed and carry the launching process's permissions. When the `DOC_TEST_MODE` environment variable is set, a temporary directory is used instead. It holds a small Fibonacci fixture named `sample.py` and is removed on exit.

```python
if DOC_TEST_MODE:
    WORK_DIR = tempfile.mkdtemp(prefix="orchestration-")
    atexit.register(shutil.rmtree, WORK_DIR, ignore_errors=True)
    # sample.py is written into WORK_DIR here
else:
    WORK_DIR = os.getcwd()
```